**Decision guide: which Claude use-case guide matches your project?**

Anthropic's Claude Platform documentation includes in-depth production guides for five common use cases: ticket routing, customer support agents, content moderation, legal summarization, and commerce agents. Start from the job that your application has to do, and pick the guide written for it.

*Do support tickets need to be sorted and sent to the right place?* Read the ticket routing guide. It gives best practices for using Claude to classify customer support tickets and route them at scale.

*Will customers talk to a chatbot?* The customer support agent guide is the match. Its subject is building intelligent, context-aware chatbots with Claude that enhance customer support interactions.

*Does content need to be filtered?* Turn to the content moderation guide, which covers techniques and best practices for having Claude perform content filtering and general content moderation.

*Is research slowed down by legal documents?* The legal summarization guide addresses summarizing such documents with Claude, in order to extract key information and expedite research.

*Are you building an agent for shoppers or for merchants?* The commerce agent guide covers both shopping agents and merchant agents.

Two of the five guides deal with customer support, and they are easy to confuse. Ticket routing is about classifying and directing tickets, while the customer support agent guide is about the chatbot that takes part in support interactions. A team that wants both a chatbot and automated ticket sorting has a reason to read both guides.